**I've kept journals and research notes for years and never reread them. Could Claude find anything useful in there?**

Yes, this is one of the uses Claude Cowork is designed for, and it's called personal knowledge synthesis. Cowork is the part of Claude that takes on multi-step tasks with access to your files, and it's available on paid plans. It can analyze your notes, journals, or research files to surface patterns, themes, and connections you might have missed.

A request might be: "Read through my notes folder and show me the recurring themes and any ideas that connect across entries." Claude reads only the folders you've connected, so grant it access to the one that holds your notes.